Veterinary clinics send their appointment notes to a small company that condenses them into discharge summaries with Claude. The company's lead developer has started a spreadsheet with one row per clinic, assuming each will need its own registered identity before launch.

Enterprise Frontier Safeguards (EFS) on Claude Platform has a path where that isn't necessary. One user profile can cover the whole application when two things are true: the company answers No to the question about its end users, and the company itself holds the key and bucket. If both hold, a single profile approved for the whole application serves every clinic's traffic.

The profile comes with a restriction: it must be used only with that key and bucket. This path is for Claude Platform. On a cloud platform, including Claude Platform on AWS, the company asks its account team before creating any user profiles.